During a busy morning, Wen, a site reliability engineer at a logistics firm, sees the same search arrive three times within half a minute at the company's search service. She suspects that employees are resubmitting their questions.

The repeats can come from the app. Her firm runs Claude Desktop on third-party (3P) with the built-in `websearch` server set to `provider: "custom"`, so searches go to the firm's own server at `customUrl`. In Claude Desktop 20.10192.0 or later, the app can send the same search up to two more times within 30 seconds when that server doesn't answer in time (the limit is 15 seconds), or when it answers with `429` or a 5xx status.

Wen checks her logs for slow answers, rate-limit responses and server errors just before each duplicate, and plans capacity for up to three requests per search under strain.